`Reading them timed out` and `The read did not finish` are wordings that can appear in Claude Code's `Unable to read managed policy settings.` error, shown when an organization's deployed managed settings couldn't be read. For either wording, try again, and contact your administrator if it keeps happening. On macOS, a timeout like `plutil timed out after 5 seconds` can show up even when the managed preferences profile is valid, so that text alone doesn't prove the profile is broken.